Devon, an engineering team lead, is tired of Claude answering standup posts in the team's Slack channel when no one tagged it. He has been replying inside each thread to ask it to stop, one thread at a time.

Those replies only quiet the thread they are in. Claude Tag, which is Claude working in Slack, accepts a channel-wide instruction when it is posted at the channel's top level, not in a thread:

```
@Claude only respond in this channel when someone @-mentions you
```

Claude confirms the change. It takes effect for the whole channel, not only for Devon, so his teammates' untagged posts are covered too. The goal is to move the channel's **How Claude participates** setting from its default, **Respond automatically**, to **Only when @-mentioned**. If no confirmation arrives, the channel's Configure page offers another route.